Where does a Helm install of a Claude Enterprise MCP tunnel keep each credential? The connect token sits in the Kubernetes Secret `tunnel-connect`, and the setup token in `tunnel-setup`. A certificate authority (CA) of your own is in `tunnel-ca`, and your own server certificate is in `tunnel-tls`. The CA and server certificate that setup stored are in `mcp-tunnel`. Your names may differ, since a name changes when you replace a connect token or your own CA.